**Editing pass on a README for a spreadsheet chat app**

A developer forked `managed-agents/assistant-ui` from `anthropics/claude-quickstarts`, the spreadsheet analyst quickstart for Claude Managed Agents (beta), and drafted a README. A reviewer corrected four sentences.

*Draft:* "assistant-ui runs the agent and stores the conversation."
*Correction:* The framework is the front-end half. It renders the chat surface and the events it receives. The managed session, a running agent instance on the server, runs the agent loop, holds the transcript, executes tools in a sandbox and streams events.

*Draft:* "The app keeps its own list of threads and attaches sessions to them."
*Correction:* In this quickstart the sessions are the thread list. What appears inside a thread is derived as well: a single reducer takes the session event log and produces the messages and the tool cards.

*Draft:* "Users see each bash command after it has finished."
*Correction:* Users see it beforehand. Every bash command renders an inline Allow/Deny gate before it runs, which makes this app the example to study for letting people approve commands ahead of execution. The README should say "bash command" specifically, because that is the tool call the gate is described for.

*Draft:* "The agent is done once its first message arrives."
*Correction:* Events arrive in real time throughout the work, and an `agent.message` event can be followed by tool calls and further messages. For instance, an agent may announce its plan, use the `write` and `bash` tools, and then report the result. The signal that the agent has nothing more to do is the `session.status_idle` event.